**Returning a whole database when a summary was asked for**

Imagine a user in Claude asks an MCP connector for a summary, and the tool sends back a dump of the entire database. That output is far larger than the request called for, and Anthropic tells authors submitting to its connector directory not to do it. Servers are expected to fit what they return to the job. The underlying rule is to keep responses reasonably sized, listed under functional quality.